# Spotting shortened content in Claude API traces

A Full content request span that lacks its system prompt and earliest messages, or a tool span whose result is missing its final blocks, matches how oversized content gets cut in OpenTelemetry tracing for the Claude API. Either the API or the Anthropic SDK shortens content that exceeds the per-span limit. For images and documents, spans record the type alone. To confirm that shortening happened, check whether the span has `anthropic.content.truncated` set to `true`.